Every evening an agent prepares the next day's route notes for a school-bus contractor. The dispatcher wants a text message if the timetable ever switches itself off, but no message for a passing glitch.

The timed job is a scheduled deployment in Claude Managed Agents (beta, header `managed-agents-2026-04-01`), and the webhook to watch is `deployment.paused`. It fires when someone requests a pause, and automatically when a scheduled run fails with an unrecoverable error, such as an archived subagent or an archived environment. Recoverable failures, rate limits included, do not pause the deployment, so they send the dispatcher nothing through this event.

`deployment.unpaused` marks the schedule resuming and can clear the alert. The remaining deployment webhooks are `deployment.created`, `deployment.updated` (for example, a changed schedule), `deployment.archived` and `deployment.deleted`. After `deployment.deleted` no object remains to fetch.